The Claude for Nonprofits plugin covers hiring with skills that Anthropic groups under "Build the team behind the mission." They can write a job post, an interview guide, and a scoring rubric. After the hire, they can plan the new person's onboarding, and they can answer staff questions using the organization's own handbook as the basis.